**Q: `wait_for_idle` on the Managed Agents MCP server (TypeScript) gave me text in `reply`, so the agent finished its turn, yes?**

Not necessarily; check `status`. In this anthropics/claude-quickstarts server, only `status: "idle"` means the agent ended its turn, and `timeout` means it is still running. The other statuses are:

- `requires_action`: the agent is parked on a tool approval or a custom tool result that this server has no way to supply.
- `retries_exhausted`: it gave up.
- `budget_reached`: it hit its cap.
- `refusal`: its response was refused, for example by a safety classifier.
- `terminated`: the session is gone.

With each of those five, `reply` may hold a half-finished preamble.